# Troubleshooting: A Claude Code Notification Hook Shows Nothing

**Symptom.** You configured a `Notification` hook, a shell command that Claude Code runs when Claude is waiting for input or permission, but no alert is visible.

**Reproduce it first.** In Claude Code, press `Shift+Tab` until `⏸ manual mode on` appears in the status bar. Request an action that needs permission and then move away from the terminal. If no desktop notification follows, check the cause for your platform.

## macOS (`osascript`)

Notifications from `osascript` go through Script Editor, an app built into macOS. When Script Editor lacks notification permission, the command fails without any error, and the system does not prompt for access. Run the following in Terminal so that the app is added to your notification settings:

```bash
osascript -e 'display notification "test"'
```

That first run displays nothing. Open System Settings > Notifications, select Script Editor, enable Allow Notifications, and repeat the command.

## Linux (`notify-send`)

The hook command `notify-send 'Claude Code' 'Claude Code needs your attention'` depends on a desktop notification daemon. Headless servers, SSH sessions, and most containers have none. Try the command on its own:

```bash
notify-send 'Claude Code' 'test'
```

If the shell cannot find it, install `libnotify-bin` on Debian and Ubuntu, or the equivalent package for your distribution.

## Windows (PowerShell)

The Windows hook runs this command:

```
powershell.exe -Command "[System.Reflection.Assembly]::LoadWithPartialName('System.Windows.Forms'); [System.Windows.Forms.MessageBox]::Show('Claude Code needs your attention', 'Claude Code')"
```

It produces a dialog box, not a notification in the corner of the screen, so the dialog may be hidden behind the terminal window. Test the command directly in PowerShell. For Claude Code running inside WSL, also confirm that `powershell.exe` is reachable on your `PATH` through Windows interop.